**Avoiding a calendar conflict requires a way to read the day**

A user tells a Claude API agent running `claude-opus-5-6` to check Monday, March 30, 2026 and book a planning session that avoids conflicts. An event-creation tool alone cannot show what is already scheduled. Anthropic's tool-using agent tutorial solves this with a second entry in the `tools` array, next to `create_calendar_event`. Its only input is a mandatory `date` string in `date` format, and Claude sees the description "List all calendar events on a given date." The tool is named `list_calendar_events`.